While building an admin page for a gym's class-reminder texts, Kofi wants a status column beside each phone number and a way to edit it. He wonders whether reading and editing need different addresses in Zoom Phone.

They share one. In the Zoom Phone API, the opt statuses of phone numbers assigned to an SMS campaign live at a single path, and the HTTP method decides the action:

```
GET   /phone/sms_campaigns/{smsCampaignId}/phone_numbers/opt_status
PATCH /phone/sms_campaigns/{smsCampaignId}/phone_numbers/opt_status
```

As listed in `phone.md`, the endpoint inventory of the Zoom plugin for Claude, `GET` lists the opt statuses and has the operation ID `getNumberCampaignOptStatus`. `PATCH` updates them and has the operation ID `updateNumberCampaignOptStatus`. Kofi fills his column from the first call and connects the edit control to the second, substituting the gym's campaign ID for `{smsCampaignId}` in both.